Multilingual support is the Claude Platform feature name for Claude's ability to work in many languages. Performance in those languages is described by comparison with English, and it is strong relative to English. For a developer, this means an application built on Claude is not confined to English-language input and output.